A radio station's engineer restored settings from an old backup onto the machine that links Claude to the playlist scheduler. Requests have failed ever since, and the log says `refused inner TLS handshake`. She is about to regenerate certificates.

Read the rest of the line first. When the proxy of an MCP tunnel in Claude Enterprise logs this message, the line includes a `tunnel_domain` value. Compare that value with the tunnel's page, which an Owner (Owner or Primary Owner) opens from **Organization settings > Tunnels** in claude.ai. If the two differ, follow the procedure to correct the wrong tunnel domain or ID.

On Docker Compose, those values are `TUNNEL_ID` and `TUNNEL_DOMAIN` in `.env`; the Helm chart calls them `tunnel.id` and `tunnel.domain`. After editing a setting, apply the change.